A game studio's tools programmer knows his slowdown is spread across many files, so pasting one snippet into a browser won't cover it. He wants help that works in his terminal, on the project itself.

Claude Code is built for that. Anthropic's article "Optimize code performance quickly," dated October 6, 2025, describes it as an agentic terminal coding tool that integrates with the development environment, analyzes project-wide performance patterns and directly implements optimizations across multiple files. The article says to install it with npm:

```
npm install -g @anthropic-ai/claude-code
```

He then launches it inside the project:

```
claude
```

From there he can start asking Claude about ways to optimize the code. The article points to Claude Code for performance challenges that span multiple files or need architectural changes.